When Claude declines a question in a contract-research tool for a biotech firm, the product manager wants a specific sequence: log the topic, check the user's remaining quota, and only then try a different model. The requests rely on caching, so the developer also worries about paying to write the cache twice.

Custom logic like this calls for writing your own retry on the Claude API, instead of using server-side or client-side fallback, both of which are in beta. The code detects a refusal by checking for `stop_reason` equal to `refusal`, applies the tool's rules, and sends the request to another model, since the same model usually declines again.

The trade-off is that the developer writes the retry. The developer also has to redeem fallback credit, which is what avoids paying for a second cache write on the retry.